The no-ordering guarantee of Claude Managed Agents webhooks means that events are not delivered in the order in which they occurred. `session.status_idled` may reach an endpoint ahead of `session.outcome_evaluation_ended`, and a `.deleted` event can precede the `.archived` event for the same resource. Application state should come from the resource that the handler fetches, as in this Python SDK fragment, where `event` is the result of `client.beta.webhooks.unwrap()`:

```python
data = event.data
if data.type == "session.status_idled":
    session = client.beta.sessions.retrieve(data.session_id)
```